A support engineer named Tomás receives a ticket that contains the ID of one of his organization's credentials. He needs to look at that record from a Go program and then modify it.

Two beta methods in the Anthropic Go SDK handle a single organization API key. `client.Beta.Organization.APIKeys.Get` takes a context and the key ID, and sends GET /v1/organizations/api_keys/{api_key_id}. `client.Beta.Organization.APIKeys.Update` takes the same two arguments plus an `anthropic.BetaOrganizationAPIKeyUpdateParams` value, and sends POST to that same path. Each returns `(*anthropic.BetaAPIKey, error)`, so one variable can hold either result. Below, `client` is the SDK client and `ctx` is a `context.Context`.

```go
key, err := client.Beta.Organization.APIKeys.Get(ctx, apiKeyID)
if err != nil {
	return err
}

var body anthropic.BetaOrganizationAPIKeyUpdateParams // fill in the changes
key, err = client.Beta.Organization.APIKeys.Update(ctx, apiKeyID, body)
```